Twice the request is the safe limit, leaving headroom: a pod guaranteed `256Mi` of memory and `250m` of CPU would be capped at `512Mi` and `500m`.

```yaml
resources:
  requests:
    memory: "256Mi"
    cpu: "250m"
  limits:
    memory: "512Mi"
    cpu: "500m"
```

Getting there means starting conservatively with low limits, monitoring real usage, adjusting upward as metrics indicate and sizing requests to typical use. Production workloads should always have both values set. This tuning method is from the Kubernetes Operations example skill in the enterprise-devops sample plugin of plugin-dev, in anthropics/claude-plugins-official.